The seven IAM roles of an Enterprise Frontier Safeguards (EFS) storage stack are always created, whether or not each is used. Anthropic assumes them to write, read, maintain, purge and verify retained data, to write and delete transcripts, to write and delete review cases, summaries and notices, and to read cases and the customer's responses. None of them can write, change or delete those responses. Having the full set means that a later decision about what to keep in the S3 bucket requires no CloudFormation stack update.